Thumbs-up reactions in a chat channel are how a chess coaching app's team tracks whether Claude Code's suggested changes get approved. Few people remember to react.

The Claude Code Analytics API (Admin API credentials required) reports these decisions daily under `tool_actions`. It covers four tools: Edit (`edit_tool`), MultiEdit (`multi_edit_tool`), Write (`write_tool`) and NotebookEdit (`notebook_edit_tool`). Each holds how many proposals the user `accepted` and how many the user `rejected`.

```json
"tool_actions": {
  "edit_tool": {"accepted": 45, "rejected": 5},
  "multi_edit_tool": {"accepted": 12, "rejected": 2},
  "write_tool": {"accepted": 8, "rejected": 1},
  "notebook_edit_tool": {"accepted": 3, "rejected": 0}
}
```

These are counts, so the team computes a rate itself: Edit here was accepted 45 times out of 50, or 90%. Summing the counts across records before dividing gives a team-wide rate.